# Reference card: availability of the Claude web search tool

This card covers which models, platforms and retention arrangements work with web search, the stable Claude API tool that retrieves real-time web content and cites its sources.

**Models, by family.** In the Opus line, support covers Claude Opus 5.6, 5.5, 5, 4.8, 4.7 and 4.6, plus `claude-opus-4-5-20251101`. The Sonnet line has Claude Sonnet 5.6, 5.5, 5 and 4.6. Haiku is represented by Claude Haiku 5.5 and `claude-haiku-4-5-20251001`. Claude Fable 5.2, 5.1 and 5 are supported, as are Claude Mythos 5.2, 5.1, 5 and Claude Mythos Preview.

**Programmatic check.** An application can confirm support ahead of a request by reading the model's `capabilities.server_tools.web_search.supported` value from the Models API.

**Platforms.** The tool is stable on the Claude API, Claude Platform on AWS, Claude Models on Google Cloud in both its Anthropic-managed and Google-managed forms, and Microsoft Foundry. The Google-managed offering provides only the basic version, `web_search_20250305`, without dynamic filtering (the feature in which Claude runs code to filter results before they enter the context window). Microsoft Foundry is listed with the same limit, although Foundry deployments hosted on Anthropic support dynamic filtering.

**Claude Mythos Preview.** Web search for this model is supported on three platforms: the Claude API, Claude Models on Google Cloud (Google managed), and Microsoft Foundry.

**Data retention.** Web search is eligible for Zero Data Retention (ZDR), and restrictions apply to Covered Models. Because `web_search_20260209` and later versions use dynamic filtering, they are not eligible by default for Legacy ZDR, EFS ZDR or HIPAA readiness. Putting `"allowed_callers": ["direct"]` on the tool turns dynamic filtering off.